**Whom to tell, and how often, when a bucket fails its check**

One report per failure is what the Anthropic account team needs, and it should go out immediately, since Sealed Safety Data bound for a failing customer-owned storage bucket might be lost. Repairs follow the report. Roughly a day after the time in `status.last_checked_at`, the bucket is retrieved once more from the Claude Admin API (with `anthropic-beta: efs-2026-10-01`). A continued failure means another round of repair and recheck, without a second report for the same failure. The trigger for all of this is `status.healthy` equal to `false`.